**Organization resources that an Admin API key can't manage in Terraform**

An Admin API key lets the Anthropic Terraform provider manage workspaces on the Claude API, yet it's not enough for every organization resource. Service accounts, workspace service accounts, federation issuers, federation rules and federation rule workspaces sit behind endpoints that take neither that key nor a Developer API key scoped to a workspace. What those endpoints require is a token holding the `org:admin` scope. To get one, configure a federation rule with `org:admin`, or sign in using `--scope org:admin`.